A lone platform engineer at a startup watches traffic climb each week and worries that a handful of people cannot keep the service fast. BrainLogic's lean engineering team handled rapid growth with Zapia, its Claude-powered assistant for Latin American messaging apps. According to Anthropic's case study, the team developed and scaled Zapia with Google Cloud services such as Cloud Run and Cloud Firestore. Google Cloud's integrated observability and monitoring tools, which show how a system is behaving, helped them maintain high performance as usage grew. Running the model on the same platform also helped. Juan Olloniego, BrainLogic's Head of Engineering, said: "Having Claude on Google Cloud makes it faster to call other APIs and services."